Claude for Legal's connector guide (CONNECTORS.md in anthropics/claude-for-legal) asks that an MCP (Model Context Protocol) connector offer read-heavy tools, meaning tools that search, fetch and list. Write tools, such as those that create, send or file, come with a condition: they need an explicit confirmation prompt on the client side. The guide also tells connector authors to state that requirement in their tool descriptions.